**Off, then on again, before the user speaks**

A user who disables fan-out and re-enables it between two messages produces no exit notice in Anthropic's Python orchestration mode example for the Claude API. Disabling merely marks the `MODE_EXIT` system message as owed on the following user turn, and re-enabling withdraws that mark. Two other cases also send no exit: requesting the state the agent is already in, and disabling a mode that was never announced. The method holding these rules is `ModeAgent.set_mode`; its notices are mid-conversation system messages, limited to supporting models and platforms.

```python
agent.set_mode(False)  # exit pending if the mode was announced
agent.set_mode(True)   # pending exit cancelled
```